**Reconnection of claude.ai-proxied MCP servers**

claude.ai-proxied MCP servers are Model Context Protocol servers that a session reaches through claude.ai. Version 0.2.119 of the Claude Agent SDK for TypeScript changed how long-running SDK sessions treat them: after a transport-stream abort, in which the stream carrying the connection is cut off, the session reconnects the server.